**Q: My plan is to fill the Claude API's prompt cache before real traffic arrives. I figure any request will do for that. Correct?**

Half correct. Filling the cache ahead of time is possible, and the term for it is pre-warming. Your assumption that anything goes is the mistaken part, because pre-warming rejects some things. Read what it rejects at `https://platform.claude.com/docs/en/build-with-claude/prompt-caching.md` before you build the warm-up step.

Two more caching pitfalls deserve attention during the same visit. One is invalidation: the page lists what invalidates the prompt cache. The other is the timing of concurrent requests, meaning requests that you send in parallel. Both topics are covered on that prompt caching page alongside the pre-warming rules.